**Reading `2/2`, route names and `at capacity` in Helm output**

Suppose `kubectl -n mcp-tunnel get pods -l app.kubernetes.io/component=gateway` prints `2/2` in the `READY` column for every pod. Suppose also that the tunnel client's logs contain your route names on the `relay authenticated` lines and never say `at capacity`. That combination is the expected result for a Claude Enterprise MCP tunnel deployed with Helm, and it means the connection check has passed. Output that differs on any of the three points needs troubleshooting.